SEP-2575, titled "Make MCP Stateless", is a Standards Track proposal for the Model Context Protocol (MCP). It was created on 2025-06-18 and its status is Final. Having reached that status, the document is kept as a historical record of the design as it was accepted. Changes made to the protocol after finalization do not appear in it, so an implementer who needs authoritative requirements should read the current MCP specification and its changelog.